**Does a null `workspace_id` mean Default Workspace?**

*Our inventory script calls Anthropic's Admin API with `anthropic-version: 2023-06-01` and labels every API key with `workspace_id: null` as "Default Workspace". A colleague says that's wrong. Is it?*

Your colleague is right. On `2023-06-01`, `null` covers two different cases: a key in the Default Workspace and a key for all workspaces. That field alone cannot tell you which one you have, so the script mislabels all-workspaces keys.

API version `2026-10-21` separates them. It drops `workspace_id` from API key responses and returns `scope`. A Default Workspace key has the workspace's actual ID in `scope.workspace_id`, while an all-workspaces key has `scope: {"type": "organization"}` and no `workspace_id`. Move to that version and branch on `scope`.